A database administrator at a ticketing company is asked to let an assistant query sales data, and she worries about stray writes and runaway jobs. For the analysis delegate of the merchant agent in anthropics/commerce-agents, the helper that investigates data through `run_analysis`, the responsibility is split.

Before the backend runs a query, `check_analysis_sql` refuses anything other than one SELECT without comments. The backend owns the read-only role and the merchant scoping, so those two are for her team to set up.

Each query is bounded by `analysis_query_timeout_s` and by `cap_analysis_table`, which uses `max_analysis_rows` and `max_analysis_table_chars`. The run as a whole is bounded by `analysis_timeout_s`, `max_analysis_iterations` and `max_delegate_calls_per_turn`. She can tune the first group for single heavy queries and the second for long investigations.